A report that shows how many message batches arrived on each page of the Claude API's batch list needs the pages themselves, not one continuous run of items. In Go, that means fetching the first page, handling its contents, requesting the next, and stopping when the page variable is `nil`, with one error check at the end. The Anthropic Go SDK supports this pattern through `client.Messages.Batches.List()` and `page.GetNextPage()`:

```go
page, err := client.Messages.Batches.List(context.TODO(), anthropic.MessageBatchListParams{
	Limit: anthropic.Int(20),
})
for page != nil {
	fmt.Println("batches on this page:", len(page.Data))
	page, err = page.GetNextPage()
}
if err != nil {
	panic(err.Error())
}
```